# Troubleshooting: a Claude Code PreToolUse hook does nothing on Windows

`PreToolUse` hooks inspect a tool call before Claude Code processes it. Two Windows differences can make such a hook appear inert.

## Symptom 1: writes under `src` are never caught

**Cause.** On Windows, `tool_input.file_path` uses backslashes. A `Write` call delivers this:

```json
{
  "hook_event_name": "PreToolUse",
  "tool_name": "Write",
  "tool_input": {
    "file_path": "C:\\project\\src\\index.ts",
    "content": "..."
  }
}
```

Running the hook under Git Bash changes nothing, even though `$PWD` there looks like `/c/project`. A test for `/src/` never matches the backslash form, and the tool call goes ahead as though the hook had found nothing to block.

**Fix.** Convert the separators before comparing. In a Bash script file:

```bash
FILE_PATH="${FILE_PATH//\\//}"
```

The Python equivalent is `file_path.replace("\\", "/")`. After that, look for a segment such as `/src/`. Do not anchor the pattern with `^`, because the path is absolute.

## Symptom 2: the shell-command hook never fires

**Cause.** The hook matches only `Bash`. On Windows, wherever Claude Code's PowerShell tool is enabled, PowerShell is treated as the primary shell and shell commands are routed through it. On a Windows machine without Git Bash, the PowerShell tool is enabled automatically and the Bash tool is not registered at all, so a `Bash`-only hook has nothing to match.

**Fix.** Match `Bash|PowerShell`. The PowerShell tool's `tool_input` has the same fields as Bash: `command` (for example `"Get-ChildItem -Recurse"`), an optional `description`, an optional `timeout` in milliseconds, and `run_in_background`. Code that reads `command` finds it in the same place, although the text is now PowerShell syntax.